**Receive mode, step 1, of the ip-legal cease-desist skill**

Receive mode (`/ip-legal:cease-desist --receive`) of the cease-desist skill in Anthropic's ip-legal plugin triages a cease-and-desist letter someone has sent. Its first step has Claude read the letter and extract the sender, the recipient, the delivery method and date, the asserted right, the alleged conduct, the legal basis, the demand and whether a deadline is stated, the threats, and the tone. Tone is classed as firm, soft or scorched-earth. The skill notes that a counsel signature usually signals seriousness.